`aws-external-anthropic:CreateSession` authorizes `POST /v1/sessions` on Claude Platform on AWS, and it also opens an indirect path for writing to memory stores. A principal holding this AWS IAM action can attach a store to a session with `read_write` access, the default, after which the session's agent can write to the store. The path stays open even when all four actions covering the write routes under `/v1/memory_stores` are denied: `CreateMemoryStore`, `UpdateMemoryStore`, `ArchiveMemoryStore` and `DeleteMemoryStore`.